# Planning note: what the unified Plugins rollout changes for Claude admins

**Scope.** Claude is consolidating plugins, skills, and connectors into one Plugins experience, on the web and in the Claude Desktop app. This note covers what admins of Team and Enterprise organizations should expect.

**Timing.** Team plans receive the new page gradually, beginning November 30, 2026. For Enterprise plans it is on by default and rolls out in the weeks that follow. People who use Free, Pro, Max, or Ultra plans already have it.

**Effect on members.** Whatever members have installed, whether connectors, skills, or plugins, remains installed and usable. Most users and most organizations have nothing to do.

**Effect on Organization settings.** Two areas, Plugins & skills and Connectors, merge into a single Plugins group. Inside that group are separate pages for:

- plugins
- connectors
- policy
- marketplaces
- requests

The grouping is not a full merger of controls. Most existing admin controls stay in place, and the controls for plugins and those for connectors stay mostly separate.

**The case that needs a decision.** An organization with Skills enabled can let the rollout arrive without acting. An organization with Skills turned off has a choice to make before November 30, 2026, the date on which the Skills-off rule changes for both Team and Enterprise plans. Turning Skills on keeps plugins working in Claude Desktop. Leaving Skills off blocks them.